A wedding planner's developer wants the venue details given in a morning chat with an agent to be available when a separate chat starts in the afternoon. Claude Managed Agents sessions are isolated by design, so he needs something that outlives any one of them. That is a memory store. As the Code with Claude 2026 workshop "Agents that remember" describes it, a memory store is a persistent, filesystem-like store that the agent can read from and write to across sessions. Attaching the same store to two sessions gives them shared memory. For his case, he creates one store and attaches it to both the morning and afternoon sessions, so the later one can read what the agent wrote during the earlier one.